An analyst at a property firm has described a specialist worker with `AgentDefinition`, but nothing yet connects it to the main agent. In the Claude Agent SDK for Python, such sub-agents are registered by name in the `agents` field of `ClaudeAgentOptions`.

```python
from claude_agent_sdk import ClaudeAgentOptions

options = ClaudeAgentOptions(
    mcp_servers={"myserver": my_server},
    allowed_tools=["mcp__myserver__tool_name", "Task"],
    agents={"researcher": researcher},
)
```

Here `researcher` is the analyst's `AgentDefinition`, and the dict key `"researcher"` is the name it is registered under. The allowlist matters too. Sub-agents are spawned via the `Task` tool, and Anthropic's Agent SDK workshop example accordingly lists `"Task"` in `allowed_tools` next to the custom tool `mcp__myserver__tool_name`. The analyst follows the same pattern, adding both the `agents` entry and `"Task"`.